# Personal or work account: how the two paths into Claude's Microsoft 365 connector differ

The Microsoft 365 connector has two sign-in options, and the plan determines whether both appear.

| | Work or school account | Personal Microsoft account |
|---|---|---|
| Claude plans | All plans | Free, Pro, Max, and Ultra; option not shown on Team and Enterprise |
| Account | Microsoft 365 account tied to a Microsoft Entra tenant | Outlook.com, Hotmail, Live, or MSN, for example |
| Consent | One-time consent by a Microsoft Entra Global Administrator | Each person consents for their own account, with no admin step |
| Conditional Access and app assignment | App assignment can restrict who uses the connector | Microsoft Entra controls such as these don't apply |

The option has to match the account. Someone who enters a personal account under the work or school option gets an authentication error.

Personal accounts run on their own Microsoft applications, which accept only personal accounts. An organization's tenant applications and its consent play no part in those connections.

Removing access differs accordingly. For work or school accounts there are four levels of revocation:

1. **Individual:** the user disconnects via Customize > Connectors.
2. **Admin:** on Team and Enterprise plans, Owners disable the connector in Claude organization settings, and all team members are affected.
3. **Permission:** specific permissions are revoked in Microsoft Entra Admin Center.
4. **Tenant:** all permissions are revoked in Microsoft Entra Admin Center.

A person with a personal account disconnects in Customize > Connectors and can also remove the permission in their Microsoft account.